**Which leaf schema can commit to a profile ID?**

Data that is accessed or preserved may have been created under a user profile, and the Activity Feed can serve that profile's ID on the Access Transparency event:

```json
"user_profile_id": "uprof_01H7Z9W1CEpdPaGUP2rbg1XD"
```

In the beta transparency log of the Claude Compliance API, version `0x01` leaves (log entries) have no place for this value, since that version consists of 11 required fields only. The schema that can hold it keeps those same 11 required fields and lists `user_profile_id` as its one optional field. That schema is leaf version `0x02`.